**Where do the model, system prompt and tools go in Claude Managed Agents? And if one run needs a different system prompt, am I stuck making a second agent?**

All three, `model`, `system` and `tools`, are set on the agent object. In TypeScript you supply them to `client.beta.agents.create`:

```typescript
const agent = await client.beta.agents.create({
  name: "Code Reviewer",
  model: "claude-opus-5-6",
  system: "You are a senior code reviewer.",
  tools: [
    {
      type: "agent_toolset_20260401",
      default_config: { enabled: true, permission_policy: { type: "auto" } },
      configs: [
        { name: "web_fetch", enabled: false },
        { name: "web_search", enabled: false },
      ],
    },
  ],
});
```

A one-off variation doesn't require another agent. When creating the session, use the `agent_with_overrides` form of its `agent` field to override `model`, `system` or `tools`. The override applies to that session only, and the agent must still exist beforehand.